**What does Field monitor read, and where does the result end up?**

Before I try this Claude Managed Agents template, I'd love to know its inputs and outputs. Does it only look at company blogs, and how far back does it go?

**Answer:** Its reach is wider than company blogs. The Field monitor instructions take a topic and a lookback window, which is the period of time to cover and defaults to 7 days. They tell the agent to search arXiv, Hacker News, lobste.rs and high-signal blogs for posts in that window that match the topic. The blogs named are OpenAI, Anthropic, DeepMind and the well-known substacks. The final step is to write a dated digest page to Notion, under the team's field-watch database.